The `<query>` and `<documents>` tags structure the basic answer prompt in the Claude Cookbook guide to retrieval augmented generation (RAG), published July 2, 2024. The first pair encloses the question and the second encloses the retrieved context. Instructions after them ask Claude to stay faithful to that context, to depart from it only when 100% sure of the answer, and to skip preamble.

```python
prompt = f"""
You have been tasked with helping us to answer the following query:
<query>
{query}
</query>
You have access to the following documents which are meant to provide context as you answer the query:
<documents>
{context}
</documents>
Please remain faithful to the underlying context, and only deviate from it if you are 100% sure that you know the answer already.
Answer the question now, and avoid providing preamble such as 'Here is the answer', etc
"""
```